**Which Dropbox files Claude can work with**

Only files that the user already has access to are within Claude's reach when Dropbox is connected to it. If a person has no access to a given file in Dropbox, Claude does not work with that file on their behalf, because existing Dropbox permissions are respected. This is how the Claude marketplace listing describes access for the Dropbox connector for Claude, the integration for searching, organizing and acting on Dropbox content.